**`GET /v1/organizations/connector_requests` and departed members**

`GET /v1/organizations/connector_requests` in the Claude API lists Connector Requests, the records that gather members' requests for a connector in claude.ai's connector directory. It counts only requests from current members of the organization. When a member leaves, their requests stop counting, and a Connector Request that has no requester left is no longer returned. The endpoint belongs to the Connectors API, a beta available only to Claude Enterprise organizations.